**Starting over with another bucket name**

Choosing a different Amazon S3 bucket name after a name conflict involves removing two things first. One is the failed stack in AWS, and the other is the storage destination that you created for the bucket in the Claude Console. With both gone, connect a fresh storage destination under the new name. Those steps resolve a CloudFormation deploy that failed on an already-taken bucket name during customer-owned storage setup for the Enterprise Frontier Safeguards (EFS) beta.